A restaurant group's agent uses Claude to edit menus in a desktop point-of-sale app. The developer's driver handles an off-screen click position by nudging it to the nearest edge. With the beta computer toolset in the Claude Python and TypeScript SDKs, the driver should refuse such a point instead, because moving it into range would click where Claude didn't choose. The driver, a subclass of `BetaAbstractComputerToolset20260801`, raises `ToolError` with a message naming the point and the bounds. Claude reads the message and can send a corrected call.

```python
from anthropic.tools import ToolError

def check_point(coordinate: list[int]) -> None:
    x, y = coordinate
    width, height = 1280, 720
    if not (0 <= x < width and 0 <= y < height):
        raise ToolError(f"[{x}, {y}] is outside the {width}x{height} screenshot")
```

TypeScript drivers import `ToolError` from `@anthropic-ai/sdk/helpers/beta/toolsets` and throw it.